**Where do I go to see which cloud tools Claude can connect to and add one?**

Two places let you browse and add remote connectors: the connectors page and the Connectors Directory. Remote connectors link Claude through the web to cloud services you sign into, such as GitHub, Slack, Notion or Linear. After you add one, it is available on web, mobile, Cowork, Claude Desktop and Claude Code without extra setup. Tools that run on your own computer take a different route: they use desktop extensions, which you install from the settings in Claude Desktop.